An engineering manager's architecture call ran forty minutes and resolved one thing: which of two queueing approaches the team will adopt. A general set of meeting notes isn't what he wants to share. He wants a document about that choice, and he is about to start it from a blank page.

Claude Tag can write it from the thread where the call recorder posted the transcript. Claude produces whichever document is named, working from that same thread, so when a call settled a single question, asking for a decision doc in place of notes is the fitting request. The manager replies in the transcript's thread with something like "@Claude, write a decision doc on the queueing choice instead of meeting notes."